Writing five sentences of global instructions, or creating a project around work that is already in progress, are the two starter actions that the Claude Academy course "Introduction to Claude Cowork" groups under setting up memory. A Claude Cowork user can choose either route. Someone in the middle of an ongoing stream of work can make a project for it, while someone else can begin with the short instructions block.